**How Claude learns which tabs exist after `list_tabs`**

After a successful `list_tabs` call, Claude gets no separate text from a custom driver in the beta SDK browser toolset (Python, TypeScript). The same goes for `close_tab`, `new_tab` and `switch_tab`. In these cases all it reads is the block that the SDK constructs from the driver's state report. Other successful calls, such as a screenshot or a click, end with that block after their own content, and error results omit it. The block's name is `browser_state`.